**Changing Claude Code's configuration without leaving the app**

A freelance web developer adjusts how Claude Code behaves on her laptop every few weeks. Each time, she leaves Claude Desktop, searches for the configuration file, opens it in a text editor and switches back.

Claude Desktop v18.19841.1 (2026-12-01) added editing of Claude Code's `settings.json` inside the app. She opens Settings, goes to Claude Code and edits the file there. The editor covers the `settings.json` on this computer, meaning the one where Claude Desktop is running.

The feature isn't available in three cases:

- in third-party deployments, where Claude Desktop is deployed with a third-party provider
- where the `allowedWorkspaceFolders` setting is set
- where a HIPAA restriction applies

None of these applies to her personal laptop, so she can drop the text-editor detour.